After a merger, Fatima supports one division on AWS and another on Azure. She needs two device profiles for the same desktop app and keeps mixing up which setting belongs to which cloud.

In Claude Desktop's managed configuration, the key prefix tells them apart. The baseline set, listed under v1.3036.0 (2026-04-16), included five string keys for Bedrock: `inferenceBedrockRegion` (AWS region), `inferenceBedrockBearerToken` (AWS bearer token), `inferenceBedrockBaseUrl` (Bedrock base URL), `inferenceBedrockProfile` (AWS profile name) and `inferenceBedrockAwsDir` (AWS config directory).

For Azure AI Foundry it included two strings: `inferenceFoundryResource`, the resource name, and `inferenceFoundryApiKey`, the API key.

These are MDM key names for plist or registry deployment. Fatima puts the `inferenceBedrock` keys in the AWS division's profile and the `inferenceFoundry` keys in the Azure division's profile. `inferenceFoundryResource` asks for a name, while `inferenceBedrockAwsDir` asks for a directory.